An IT administrator, Farah, gets a ticket from a designer on macOS. Weeks ago they allowed Claude Code's background sessions (the unattended conversations in agent view, a research preview) to read `~/Documents`. After a Claude Code update, `Operation not permitted` is back, and the designer sees only an odd numeric item among the permissions.

That item may be the right one. In System Settings, both the Privacy & Security > Files and Folders list and the Full Disk Access list can show the entry as Claude Code, or under the path or file name of the `claude` binary. The file name can be a version number such as `2.1.316`.

When the error returns after an update, Farah checks the lists for a new entry, such as one named for the new version. If one is there, she grants it access.